**An agent goes idle at 14:00: when is its server copy gone?**

If an agent last uses its server-held Claude conversation at 14:00 and never touches it again, the conversation, system prompt and tools are deleted by 15:00 at the latest. The clock starts at the most recent use, and the limit is 1 hour. Picking the work up after deletion means sending the full conversation in a new create request. This rule belongs to message threads, the beta Messages API feature enabled by the `thread` parameter.